An engineering manager, Beatriz, is drafting next quarter's budget. Her team wants Claude fixing bugs from GitLab issues, and she has written down a single line for "AI usage". A colleague tells her that a second expense is missing.

Claude Code for GitLab CI/CD (currently beta, maintained by GitLab) carries two costs. The first is GitLab Runner time. Claude executes on the team's own GitLab runners and uses up compute minutes, and the runner billing of the team's GitLab plan gives the details.

The second is API cost. Every interaction with Claude consumes tokens according to the size of the prompt and the response, and the amount shifts with how complex the task is and how large the codebase is. Anthropic's pricing covers that side. Beatriz splits her line in two, one for runner minutes and one for tokens.